Merging duplicate listings across a dental-supply distributor's catalog takes Claude many steps in its sandbox. The reply sometimes ends before the job does, and the developer's workaround is to start over from the original prompt. That discards finished work. When a turn using the code execution tool returns the stop reason `pause_turn`, the API has paused a long-running turn, and Claude can resume it.

The continuation request needs two things. First, it passes the paused response back as-is. Second, it sends that response's container ID (`response.container.id` in the Python SDK) in the top-level `container` parameter. Omitting the ID is the costly mistake: the request then runs in a new container, and the partly merged catalog files from earlier in the turn are lost.